Two failures can appear right after a host is added to a Claude Tag Bundle's allow entry. First, tools that depend on certificate pinning or client certificates can break, because traffic to the entry's hosts is now decrypted on its way out. Second, an `Authorization` header that Claude set itself disappears from requests to some Anthropic and GitHub hosts, `ghcr.io` among them. Both come from Agent Proxy, the proxy that applies a Bundle's allow and block entries. The Claude Tag API for those entries is in beta and restricted to Claude Enterprise organizations.